An accounting product runs a Claude agent overnight to reorganize spreadsheet exports. Some mornings the job is found waiting for a go-ahead, so a developer proposes a loop that says yes to every request. In Claude Managed Agents (beta `managed-agents-2026-04-01`), such waits occur under the `auto` permission policy, where a tool call can pause for approval. The policy is set on the `agent_toolset_20260401` toolset like this:

```json
"default_config": { "permission_policy": { "type": "auto" } }
```

The proposed loop is the pitfall to avoid: never answer `allow` to every paused call. It would approve actions that no person has looked at. When nobody is watching a run, paused calls should be answered with `deny`. The developer changes the overnight script so that it replies `deny` whenever a tool call pauses.